**Q: After an update, the cost estimate disappeared from the Usage page in our third-party Claude Desktop deployment. We still have `inferenceModelPricing` configured, and that used to be enough. What happened?**

You hit a breaking change in Claude Desktop v1.44121.1, released on 2026-09-02 and listed for third-party (3P) deployments. That release made the Usage page cost estimate require `inferenceModelPricingEnabled`.

Previously, `inferenceModelPricing` and `inferenceModelPricingMultiplier` turned the estimate on by themselves. From v1.44121.1 they only refine the estimate, and only while it is on. To get the estimate back, turn on `inferenceModelPricingEnabled`. The pricing key that you already configured will then refine the estimate again.